In a drag-and-drop automation tool, a developer at a dental-supply wholesaler types his key into a custom header that he names `token`. The step that should list recent Claude activity comes back with a 404 and the two words `Not found`.

Key-based calls to the Claude Compliance API carry the key in the `x-api-key` header, and two key types are accepted. A Compliance Access Key begins with `sk-ant-api01-`, and a Console Admin API key begins with `sk-ant-admin01-`. A missing key or a key of another type usually produces that bare 404, so the fix is to check the header name and then the prefix:

```text
GET /v1/compliance/activities
x-api-key: sk-ant-admin01-...
```

A plain Python guard catches the wrong key type before any request goes out:

```python
if not key.startswith(("sk-ant-api01-", "sk-ant-admin01-")):
    raise ValueError("Not a key type the Compliance API accepts")
```